**Retrieve local session messages (Claude Compliance API)**

"Retrieve local session messages" is an endpoint of the Claude Compliance API. It uses the GET method at this path:

```
GET /v1/compliance/apps/sessions/local/{local_session_id}/messages
```

A call reads the transcript of one local session, which is the session identified by the `local_session_id` path parameter. The messages come back oldest-first by default, so the earliest message in the transcript appears at the start of the list.